**"Marketplace is registered from an untrusted source"**

This Claude Code error means that a plugin marketplace you added uses an official or community name, such as `claude-plugins-official` or `claude-community`, while its source lies outside `github.com/anthropics/`. Claude Code refuses here rather than warning: it stops loading the marketplace and also the plugins you installed from it. To see where each marketplace was added from, run `claude plugin marketplace list` in your shell.